Probing on every request is unnecessary for a Model Context Protocol (MCP) client that follows revision `2026-07-28`. Once it knows whether a server is modern (per-request metadata) or legacy (`initialize` handshake), it SHOULD keep the answer for the lifetime of the stdio server process or the HTTP origin. Keeping it across restarts of the same server configuration is allowed (MAY), with a fresh probe when the stored assumption stops working. Caching is sound because the era is a server-level property.